# How to Turn a Claude Code Hook On and Off with a Flag File

Anthropic's claude-plugins-official GitHub repository contains plugin-dev, a toolkit for building Claude Code plugins. Its hook-development skill covers hooks, the mechanism for event-driven automation in Claude Code, and includes a reference of common patterns. Pattern 9, "Temporarily Active Hooks," produces a hook that runs only when someone has explicitly enabled it. The switch is a flag file, a file whose presence alone signals that the hook should do its work.

**1. Write the script.** It tests for the flag first and leaves with `exit 0` when the file is missing.

```bash
#!/bin/bash
# Hook only active when flag file exists
FLAG_FILE="$CLAUDE_PROJECT_DIR/.enable-security-scan"

if [ ! -f "$FLAG_FILE" ]; then
  # Quick exit when disabled
  exit 0
fi

# Flag present, run validation
input=$(cat)
file_path=$(echo "$input" | jq -r '.tool_input.file_path')

# Run security scan
security-scanner "$file_path"
```

With the flag in place, the script captures the hook input, pulls out the file path with jq, and hands that path to the example command `security-scanner`.

**2. Flip the switch.** Creating the file enables the hook, and deleting it disables the hook.

```bash
# Enable the hook
touch .enable-security-scan

# Disable the hook
rm .enable-security-scan
```

**3. Restart Claude Code.** The plugin-dev reference notes that a restart is required after creating or removing a flag file for hooks to recognize the change.

The reference lists four uses for this pattern: temporary debugging hooks, feature flags for development, project-specific validation that is opt-in, and performance-intensive checks that should run only when needed.